# Annotated log: three failures from an async tools integration

A service built on the Claude Messages API logged three different failures in one afternoon. Every request involved used async tools, which means it contained at least one of these: the wait tool, a running result (a `tool_result` with `status: "running"`), or a late result (one that follows an earlier result of the same call).

**Entry 1: status 400, type `invalid_request_error`.**

```text
messages.2.content.0: a `tool_result` can set `status: "running"`, or follow an earlier result of the same call, only when the call's tool is a custom tool that the request defines.
```

The API rejected this request before it called Claude. The text before the colon is a path, and most of these error messages open with one. Counting begins at zero, so the offending block is the first one in the third message. The rest of the message states the rule: running and late results are permitted only when the call belongs to a custom tool defined in the same request.

**Entry 2: status 404, `thread_not_found`.**

This request sent a result on a message thread. That situation can produce a 404, so a handler that expects only 400s from async tool requests will miss it.

**Entry 3: a batch result marked `errored`.**

No 400 appeared here, because the request went through batch processing, which doesn't support async tools. Inside a batch, a request that has the wait tool, or a `status` field on any `tool_result` block, ends with an `errored` result. The remedy is to send that request outside a batch.